**We never enabled anything, yet I'm told the Compliance API is already on for our linked Claude Console org. How could that be?**

Check whether your organization accepted the Enterprise Frontier Safeguards (EFS) and Enterprise Data Controls terms. Accepting them turns on the Compliance API for the organization.

A linked Claude Console organization (one that sits under a Claude Enterprise parent organization) that has accepted those terms skips the standard Compliance API setup steps and follows the separate guidance for linked Console organizations with EFS. Another explanation is possible too: when the Compliance API is enabled at the parent organization, it cascades to every linked organization, Claude Console ones included.